A solo developer building an online ticket shop asks where the notes will end up when Claude evaluates her end-to-end tests. She has explicitly requested a TestDino audit of her Playwright code, which is the case the TestDino plugin's `testdino-audit` skill handles. In the skill's preferred flow, Claude first fetches the audit context through a read-only call to the TestDino MCP server. The next step is to review the local Playwright target, meaning the test code being audited, using the context that came back. Claude is then to write its findings to a local markdown file. The skill gives `TEST-AUDIT.md` as an example name rather than a required one. This step sits between fetching the context and submitting the completed report, so she can look for the findings in that markdown file on her machine.